Fast mode on Claude Platform is available for specific supported models, and some of those models need a beta header. It has its own platform availability, access and pricing details, including which tokens the pricing applies to. Fast mode also has rate limits, interacts with prompt caching and cannot be combined with certain things. Anthropic documents a fallback pattern for it.